Nothing left over from the Fable promotion survives past November 16, 2026 at 11:59 pm PT for Claude Pro subscribers and standard Team seat holders. An unspent portion of the 50% of weekly limits available for Fable models isn't carried forward, and a Fable limit reset (which restores spent Fable usage) lapses if it was never used. Fable models stop counting against the plan's weekly usage limits and run on usage credits again. That deadline closes the week of included Fable models offered for the Claude Fable 5.2 launch.